**Where do I import the worker from for a self-hosted environment in Claude Managed Agents? Our team writes Python, TypeScript and Go.**

The self-hosted worker class in Claude Managed Agents (beta) is `EnvironmentWorker`, and each SDK has its own path: `anthropic.lib.environments` in Python, `@anthropic-ai/sdk/helpers/beta/environments` in TypeScript and `anthropic-sdk-go/v2/lib/environments` in Go. In Python, the import looks like this:

```python
from anthropic.lib.environments import EnvironmentWorker
```

You can also get a worker through the client. `client.beta.environments.work.worker(...)` is a factory that returns the same `EnvironmentWorker` class, so it is a second route to one class and not a different kind of worker. It sits alongside three client methods under `environments.work`: `poller`, `stats` and `stop`.